UI state templates, components, actions and listeners are the four parts of every example use case in the UI State and Components Specification, a design spec for the email agent demo in anthropics/claude-agent-sdk-demos. The template is one TypeScript `.ts` file that defines the persistent data. Components are several `.tsx` files that render that state in different ways. Actions are `.ts` files that change or export it, and listeners are `.ts` files that update it automatically from emails. The Task Board example uses `task-board.ts`, `task-kanban.tsx`, `create-task.ts` and `task-extractor-listener.ts`, among others.